**A team plugin catalog that doesn't appear**

Lena runs developer tooling at a game studio. She declared the studio's plugin catalog in each repository's `.claude/settings.json`, expecting anyone working in the repo to have it. A designer who started a Claude Code cloud session from the Desktop app reported that the catalog wasn't there.

The setting involved is `extraKnownMarketplaces`, where a repository lists plugin marketplaces. In an Anthropic-hosted environment, a Claude Code cloud session doesn't add the marketplaces listed under that key, even though the settings file itself is part of the cloned repository.

Lena therefore doesn't need to hunt for a typo. She can rely on repo content that does come with the clone, such as `.claude/skills/`, `.claude/agents/` and `.claude/commands/`, keeping in mind that a cloud thread in a project can skip those.